A workshop facilitator has the Deal Desk app running and now wants the lead research agent to hand work to its team of helpers. She wonders whether participants must edit their session-creation code to make that happen. They do not. In this Claude Managed Agents workshop, sessions always use `ids.agent`, meaning the latest version of the agent. Multiagent mode, in which a coordinator delegates to four research sub-agents in parallel, is switched on by a script:

```bash
bin/enable-multiagent.sh
```

The script adds the sub-agent roster as a new version of the agent. Since session creation always takes the latest version, new sessions pick up the roster automatically.